An accountant-turned-programmer is automating invoice scripts and asks `claude-opus-5-6` which Python files sit in her project folder. The reply contains a sentence of text but no file names, and she assumes the call was cut short.

The call worked as designed. With the bash tool in the request, the Claude API ends the turn with `stop_reason: "tool_use"`, a signal that Claude is waiting on the application. The content includes a block like this one:

```json
{
  "type": "tool_use",
  "id": "toolu_01A09q90qw90lq917835lq9",
  "name": "bash",
  "input": {
    "command": "ls *.py"
  }
}
```

Her code should read `input.command`, execute it in the bash session her application keeps, and send what it prints back to Claude as a `tool_result` block.